One `image` entry with an unknown digest is enough to halt a Helm upgrade of a Claude Enterprise MCP tunnel. Acceptable digests are those the operator verified, or built, for the release being installed. The entries are inspected in `rendered.yaml`, which `helm template` produces from `values.yaml` and a chart pinned by its verified version and digest:

```bash
helm template mcp-tunnel oci://us-docker.pkg.dev/anthropic-public-registry/charts/tunnel:<chart-version>@<chart-digest> \
  -n mcp-tunnel -f values.yaml > rendered.yaml
```